**Q:** Syntax check for Claude's legacy usage report: to group on two dimensions, is it a comma-separated list?

**A:** Repeat the parameter. The `/v1/organizations/usage_report/messages` endpoint groups with `group_by[]`, written once per dimension. A single `group_by[]=model&bucket_width=1d` returns daily usage by model. This request groups by `inference_geo` (the data residency dimension) and by model together:

```bash
curl "https://api.anthropic.com/v1/organizations/usage_report/messages?\
starting_at=2026-02-01T00:00:00Z&\
ending_at=2026-02-08T00:00:00Z&\
group_by[]=inference_geo&\
group_by[]=model&\
bucket_width=1d" \
  -H "anthropic-version: 2026-10-21" \
  -H "x-api-key: $ANTHROPIC_ADMIN_KEY"
```

The call needs an Admin API credential for a Claude Console organization. Since the Usage and Cost API is legacy, start new integrations on the Usage and Cost Analytics API, which is in beta.